# Troubleshooting: an MCP server rejects the token from a Claude custom connector

**Symptom.** You added a remote MCP (Model Context Protocol) server to Claude as a custom connector with an `Authorization` header, and the server refuses the credential although the token is valid.

**Likely cause.** The authentication scheme is missing. The correct input depends on which form of the **Add custom connector** dialog you used.

| Dialog shows | Bearer token | Basic authentication |
| - | - | - |
| **Request headers** | Enter `Bearer `, including the space, then the token | Enter `Basic ` and then the base64-encoded credentials |
| **Send as** | Choose **Authorization: Bearer** and enter the key alone | Choose **Authorization (no prefix)** |

Under **Request headers**, the value goes out unchanged. An entry of `your-token` reaches the server as `Authorization: your-token`, which most bearer-token servers reject, whereas `Bearer your-token` arrives as `Authorization: Bearer your-token`. With **Send as** set to **Authorization: Bearer**, Claude supplies the `Bearer ` scheme itself.

**Fix.** The saved header can't be edited. Authentication settings, meaning both request headers and OAuth credentials, are fixed once a connector is added, and so is its URL. You have to remove the connector and add it again with the corrected value.

On a Free, Pro, Max, or Ultra plan:

1. Go to your connectors at claude.ai/customize/connectors/yours.
2. Select the connector and open its three-dot menu.
3. Select **Remove** and confirm.
4. Add the connector again with the header written as the table shows.

On Team and Enterprise plans, the organization's connector is removed in **Organization settings > Connectors** instead, and members who had signed in must reconnect after it is added again.